**New to OAuth: how much can I pack into the `scope` of a workload authorization grant credential, and is any scope name fair game?**

Scopes name the access that you ask the MCP server's authorization server for, such as `tickets:read`. On a `wag` credential in Claude Managed Agents (beta), `scope` (`Scope` in C# and Go) is a space-separated list of OAuth scope values with two ceilings: 16 values and 512 characters in total. Scopes that Anthropic reserves are excluded, so not every name is allowed.

The field is optional. If you omit it, the authorization server applies its default scope or refuses the request, and that server always determines which scopes to grant.